**I want to add our GitHub Enterprise Server plugin marketplace for the whole org on claude.ai, but I'm not an Owner. What do I need?**

Adding a GitHub Enterprise Server (GHES) marketplace in the claude.ai organization plugin settings has three requirements:

- The Owner role in your Claude organization, or a Claude Enterprise custom role whose **Libraries** permission is **Can manage**. The custom role is the route for a non-Owner like you.
- Your own GitHub Enterprise account connected to Claude, with read access to the marketplace repository.
- The GitHub App from the Claude Code GHES admin setup installed on that marketplace repository.

When you add the marketplace, select your GHES instance as its source. GHES support covers Team and Enterprise plans, while the custom role option is a Claude Enterprise feature.